Preview text in Claude Managed Agents is meant to be thrown away. While the model generates, a client with live previews enabled opens an empty entry when `event_start` arrives, adds each `event_delta`'s `delta.content.text` under the key `(event_id, delta.index)`, and displays whatever has built up so far. Once the buffered `agent.message` with the matching `id` shows up, the client drops that scratch buffer and shows the message's own content. Building up a temporary copy and then replacing it is called accumulate-and-reconcile.